**Logging retries apart from errors in a Managed Agents integration**

An operator wants separate log lines for three moments in a Claude Managed Agents session: the agent is busy, something went wrong while processing, and the session is being scheduled again after an error that can be retried. Each moment has its own event. Active work shows up as `session.status_running`. A processing error shows up as `session.error`. The retry case, where the session is ready to be picked up by the orchestration system, shows up as `session.status_rescheduled`.